The brevity instruction for Claude Fable 5 governs both order and length. On order, the first sentence after finishing answers "what happened" or "what did you find," with supporting detail and reasoning placed afterward. On length, the model drops details that don't change what the reader would do next. It rules out compressing the text into fragments, abbreviations, arrow chains or jargon, and it ranks readability above conciseness.